On a Thursday afternoon, nobody at a 30-person marketing agency could use Claude. The copywriters had used it lightly all week and couldn't see why they were locked out, until Priya, an Owner of the account, noticed that one engineer had been running long Claude Code sessions.

The agency has a self-serve Claude Enterprise plan, on which usage is bought upfront as credits and everyone draws from the same balance. Heavy use by one person drains that balance faster for all, and once it reaches zero, usage stops for the entire organization until more credits are purchased. Priya restores access by buying credits in Organization settings > Usage. Because the pool is shared, monitoring and spend limits matter on this plan: the same page shows the credit balance and each member's month-to-date spending, and lets her set an individual limit for the engineer.